**Four common mistakes when managing tool context on Claude Platform**

**Mistake 1: expecting prompt caching to free up room.** Claude Platform has four approaches to tool context: tool search, programmatic tool calling, prompt caching and context editing. Three of them affect how many tokens sit in the context window. Prompt caching does not. Cached tool definitions occupy the same number of tokens as uncached ones, and only their price on subsequent requests goes down.

**Mistake 2: caching a tool list that keeps changing.** Caching works by storing a prefix once and reusing it, so it depends on definitions that stay stable between requests. The ideal case is a large but fixed tool list, where one cached prefix can serve thousands of Claude API requests.

**Mistake 3: adding tool search without counting the extra turn.** Tool search holds definitions back until Claude requests them, and the lookup costs one additional turn. The small latency is exchanged for a large reduction in baseline context usage. That exchange fits agents with 10 or more tools when most of them aren't needed on a given turn. An agent with four tools that it calls constantly does not match that description.

**Mistake 4: starting over when the history grows heavy.** A `tool_result` block carries a tool's output back to Claude and then stays in the conversation history. Developers who see these blocks crowding the window may discard the conversation and open a new one. Context editing makes that unnecessary: it removes old `tool_result` blocks that have served their purpose while the same conversation continues. It fits long conversations in which the early results no longer matter.